**My local MCP server crashed and came back up. Will my client's subscriptions over STDIO still work, and when am I allowed to subscribe in the first place?**

They have to be set up again. In SEP-2575, the Model Context Protocol proposal created 2025-06-18, a terminated STDIO connection, such as a server crash and restart, means the client MUST re-send `SubscriptionsListenRequest` to re-establish its subscriptions.

As for timing, a STDIO client can send that request (method `subscriptions/listen`) whenever it likes. The server MUST reply with a `SubscriptionsAcknowledgedNotification`. After that, notifications arrive on the bidirectional STDIO channel, and each one is tagged with the subscription's request ID. The SEP is preserved as a historical record, with the current MCP specification as the authority.